**Review comments on a draft onboarding note for the Claude API**

A teammate drafted these lines for new engineers and asked for a review:

```text
1. Create an account and use the starter credits to experiment.
2. Our Claude Team plan has nothing to do with the API.
3. Any account can ask to be invoiced instead of using a card.
4. To change the card on file, look for a separate payments site.
```

**Line 1: incorrect.** New Claude API accounts include no free credits. The API has neither a free tier nor a self-serve trial, so an engineer following this step would search for a balance that was never granted. Suggested text: "A new account comes with no free credits."

**Line 2: incorrect, and it hides something useful.** The Claude Team plan includes monthly API credits, as do the Max and Ultra plans. Claiming those credits is one way to begin using the Claude API. Suggested text: "Our Team plan includes monthly API credits; claim them to get started."

**Line 3: too broad.** Standard accounts pay with major credit cards. Invoicing and other payment methods are something that enterprise customers can arrange. The note should state which kind of account we hold. Suggested text: "Standard accounts use a major credit card; enterprise customers can arrange invoicing."

**Line 4: wrong location.** Payment methods are managed in the Claude Console, on the Billing page where credits are also bought. Giving the exact address saves a search.

Revised version:

```text
1. A new account comes with no free credits.
2. Our Team plan includes monthly API credits; claim them to get started.
3. Standard accounts use a major credit card; enterprise customers can arrange invoicing.
4. Manage payment methods at platform.claude.com/spending/billing.
```